**Can I actually hit Anthropic's published search benchmark numbers myself, or do they use some internal setup?**

You can reach them on the public Messages API. The Claude Cookbook notebook "Reproduce Claude's agentic search benchmark scores in the Messages API," published June 25, 2026, states that running its harness configuration over the full DeepSearchQA-900 and BrowseComp-1266 sets reproduces the scores published in the model cards. The harness is a Python agent loop built on programmatic tool calling, server-side compaction and task budgets. The notebook's live cells run only three demo questions and do not re-execute the full benchmarks, so you supply the complete datasets yourself. When third-party evaluations come in lower than the published scores, harness configuration is a common reason.